Why does nobody seem to read my screenplay? A first-time writer who has sent out a finished draft and heard nothing back might ask exactly that. Anthropic's case study on Jumpcut, the company behind the Claude-powered script analysis tool ScriptSense, explains the bottleneck. Each year hundreds of thousands of screenplays compete for attention from creative executives, agents, managers and talent. Analyzing a single script carefully takes hours. Faced with that arithmetic, many decision makers prioritize reading projects from established writers. The case study says this leaves most scripts unread and hinders the production of novel ideas from new writers. Jumpcut built ScriptSense to address this problem by reducing the time each script takes to analyze.